The "Tool use with Claude" module of the Claude Academy course "Claude on Google Cloud" covers tool functions, tool schemas, handling message blocks, sending tool results and multi-turn conversations with tools. It continues with using multiple tools, the batch tool, tools for structured data, the text edit tool and the web search tool, then finishes with a quiz.